On Claude Platform on AWS, a model is identified by its Claude API model ID, so Claude Sonnet 5.6 is `claude-sonnet-5-6`. Where the Claude API has an alias for a model, the dateless form is the one used. Bedrock-style IDs such as `global.anthropic.claude-sonnet-5-6` are not the identifiers on this platform. Its model lifecycle is Anthropic's first-party lifecycle.